Thinking block clearing frees the context space taken up by earlier thinking blocks in a Claude API conversation. A thinking block is the part of a response that comes from Claude's reasoning before it answers. Blocks from previous turns remain in the conversation and count as input, and clearing recovers the room that they occupy.